An infrastructure engineer connects Claude Desktop to a fresh dev box and starts working right away, with no login step on the box. Later, a review script that calls `claude` from a hook fails there, and he wonders why Claude Code works in one place and not the other.

In an SSH session, which runs Claude Code on a remote machine, Desktop signs the session in with his Claude account, so the session itself needs no sign-in on the box. That covers the session only. A hook or script that runs `claude` needs its own sign-in, and so does running this himself in a shell there:

```
claude remote-control
```

He signs in to Claude Code on the dev box. That sign-in remains saved on the remote machine until he logs out there.